A prototype that still lives on its hosting provider's shared domain isn't ready to be published as a Linked billing app (Claude Platform OAuth, beta). The address you present has to be on a domain that belongs to you, and you need access to edit its DNS records unless your organization proved that domain earlier. The setting in question is the app's homepage. Enter it in the Claude Console on the **Appearance** tab, or set it through the **Prove your domain** step in the app page's checklist.